**`--force` on a sandbox pod delete**

`--force` hides a sandbox pod without stopping it, so leave it off when you delete a self-hosted Claude Managed Agents pod on Kubernetes:

```bash
kubectl -n cma delete pod "${POD:-${SANDBOX:?}}" --grace-period=1
```

Here `POD` and `SANDBOX` hold the pod's and the sandbox's names. `kubectl` prints `deleted` early, the old pod can run until the command returns, and a replacement pod can start. After a hang that follows `deleted`, Ctrl+C keeps the delete in effect. Resume at the process-killing step for `Terminating` pods, naming the pod as `${POD:-$SANDBOX}`.